Meeting notes written in Google Docs can contain decisions, proposals and follow-up actions, and extracting them is a task that Automations.app assigns to one of its skills. That skill is part of Google Docs Skills - Automations.app, a 12-skill plugin listed in the Claude marketplace, and it goes by the name google-docs-meeting-decisions.